Hana runs a news digest and sorts headlines into sections with a spreadsheet of trigger words. She would like each headline to come back with a list of sections and a strength for each. Tool use on the Claude API handles this with a schema that nests objects inside an array. The Claude Cookbook's JSON extraction recipe (April 3, 2024) defines `print_classification` in Python and sends it to `claude-haiku-5-5`:

```python
tools = [{
    "name": "print_classification",
    "description": "Prints the classification results.",
    "input_schema": {
        "type": "object",
        "properties": {
            "categories": {
                "type": "array",
                "items": {
                    "type": "object",
                    "properties": {
                        "name": {"type": "string", "description": "The category name."},
                        "score": {"type": "number", "description": "The classification score for the category, ranging from 0.0 to 1.0."},
                    },
                    "required": ["name", "score"],
                },
            }
        },
        "required": ["categories"],
    },
}]
```

The `categories` array is required. Every item in it needs both a string `name` and a numeric `score`, with the 0.0 to 1.0 range given in the description.